**Is there a ready-made way to retry on another model when Claude refuses?**

*Sometimes Claude declines a request and I get `stop_reason: "refusal"` back. I was going to write my own wrapper that resends to a different model, but maybe something already exists?*

It does. The Anthropic SDK ships with a refusal-fallback middleware. Middleware is code that runs around the SDK's HTTP requests, and this built-in one reacts to declined requests: when a response carries `stop_reason: "refusal"`, it automatically resends the request to a fallback model.

Three conditions matter before you drop your wrapper idea. The middleware does nothing until you register it. It handles requests made through `client.beta.messages` (the spelling varies by language). And for streaming requests it may hand a refusal back to your code without resending, even with a fallback model still left.